Working from a rural cottage on a slow connection, Gareth tries to add his company's collection of Claude Code plugins. The repository is huge, and the download gives up after two minutes each time.

Two minutes is the default limit. Claude Code allows 120000 milliseconds for cloning or refreshing a plugin marketplace, the source from which plugins are installed. The environment variable `CLAUDE_CODE_PLUGIN_GIT_TIMEOUT_MS` changes that timeout, and increasing it is the fix for large repositories or slow network connections. Gareth allows ten minutes, setting it in Windows PowerShell before he launches:

```powershell
$env:CLAUDE_CODE_PLUGIN_GIT_TIMEOUT_MS = "600000"
claude
```

The timeout covers later refreshes as well as the first clone. Because a shell variable lasts only for that terminal session, he also adds it under `env` in his `settings.json`.